**Q: We love giving our Slack bots silly names. Can we rename Claude Tag to match our team, maybe with a custom handle and our mascot as the avatar?**

You can't. The Claude app in Slack has the same name, @-handle, and avatar in every workspace, and Claude Tag offers no rename or rebrand setting. What you can customize is behavior and access: connectors for the systems Claude reaches, plugins and skills that teach it tools or processes, custom instructions read in every session at a channel, workspace, or organization scope, and channel memory of facts it saves while working. None of these changes how the app is named or pictured.